NetSuite, SAP, QuickBooks and Xero are named in the connectors document of the finance plugin in Anthropic's knowledge-work-plugins repository, but only as other options. None of them comes as an included server, because, as `finance/CONNECTORS.md` records, there are no supported MCP servers yet for their category. That category is ERP / accounting, and the plugin's files refer to it with the placeholder `~~erp`.